**How to Get Started with the Mitratech Legal Plugin for Claude**

Mitratech Legal, listed in the Claude marketplace, connects Claude to the Mitratech Legal Platform with ARIES™. Once it is working, you can look things up, get matter summaries and act on your TeamConnect matters, invoices, approvals and records from Claude. These steps cover what has to be in place and what to expect.

1. **Confirm the ARIES™ module.** The plugin requires TeamConnect with the ARIES™ module. TeamConnect without that module does not meet the stated requirement.

2. **Have the MCP server set up.** The second requirement is an MCP server, and your ARIES administrator is the person who sets it up. The setup steps are published at docs.aries.ai/claude.

3. **Add the plugin.** The Mitratech Legal page in the Claude marketplace has an "Add to Claude" link.

4. **Sign in as yourself.** You use your own TeamConnect account. According to the listing, this means Claude sees and changes only what your TeamConnect permissions allow.

5. **Respond to approval prompts.** Most of the plugin's tools do nothing but read data. The listing says that before any tool creates, changes or deletes a record in TeamConnect, Claude asks for your approval.

Steps 4 and 5 describe two separate limits. Your TeamConnect permissions set the range of what Claude can see or change at all, and your approval is requested before a tool that creates, changes or deletes a record is run.